**Q: If my tool evaluation shows a green check on a task, that means the tool is working well, right? I was planning to look only at accuracy.**

A correct answer can hide a rough path. The sample report in the Claude Cookbook "Tool evaluation" recipe (September 2025; its Python agent loop sets the model to `claude-sonnet-4-6`) shows this in the mortgage payment task. The agent's answer, `1013.37`, matched the ground truth and was marked correct, yet it took 6 calculator calls and 19.65 seconds. The agent hit an error when it used `^` for exponentiation, and the rounding functions it tried were unavailable. The Correct mark showed none of that. The problems appeared in the agent's Summary of its steps and in its Feedback on the tool, so read those along with the call count and duration.